# Briefing: cross-origin isolation on CloudFront, App Engine and Netlify for Zoom web apps

**Background.** Anthropic's knowledge-work-plugins GitHub repository contains a partner-built Zoom plugin, and one of its Meeting SDK Web references covers SharedArrayBuffer (SAB). This web API enables shared memory in JavaScript, which significantly improves the performance of WebAssembly-based features. Zoom's advanced features are powered by it. SAB requires cross-origin isolation, which the hosts below establish through HTTP response headers.

**AWS CloudFront.** The mechanism is a Response Headers Policy. Open CloudFront > Policies > Response headers, create a custom policy containing `Cross-Origin-Opener-Policy: same-origin` and `Cross-Origin-Embedder-Policy: require-corp`, and attach that policy to the distribution.

**Google App Engine.** Both headers are declared in `app.yaml`, under the `http_headers` key of a handler:

```yaml
handlers:
  - url: /.*
    static_files: index.html
    upload: index.html
    http_headers:
      Cross-Origin-Opener-Policy: same-origin
      Cross-Origin-Embedder-Policy: require-corp
```

**Netlify.** The same pair belongs in a file named `_headers`, located in the publish directory, beneath the path `/*`.

**An alternative value.** All three configurations above use `require-corp`. The reference also documents a credentialless method, which pairs `Cross-Origin-Opener-Policy: same-origin` with `Cross-Origin-Embedder-Policy: credentialless`. By the reference's account, this variant is more compatible with third-party content, and its browser support matches that of the `require-corp` method.